A consultancy builds the same document-sorting agent for several clients. One client buys through AWS, another through Google Cloud and a third through Microsoft. The lead developer wants to know whether the SDK helper that executes Claude's function requests can be used in every deployment.

That helper is the tool runner, the part of the Claude SDKs that handles the agentic loop of tool calls and results, along with error wrapping and type safety. It is offered in beta on each of these platforms:

- Claude API
- Amazon Bedrock
- Amazon Bedrock (bedrock-runtime)
- Claude Platform on AWS
- Claude Models on Google Cloud (Anthropic managed)
- Claude Models on Google Cloud (Google managed)
- Microsoft Foundry

All three clients are covered by that list. The status is beta on every one of them, which the developer can note in each client's project plan.